"MET" is one of the statuses that a coverage policy criterion can receive in the Intake & Assessment subskill of Anthropic's Prior Authorization Review skill (anthropics/healthcare repository), alongside NOT_MET and INSUFFICIENT. Claude is told not to mark a criterion as "MET" without specific evidence. For each criterion it evaluates, it is expected to document the exact clinical facts that support it, in clear and specific terms.